The `spend_summary` on a Claude Enterprise spend limit increase request gives the reviewing admin live context: the member's current effective spend limit and their period-to-date spend. The Spend Limits API normally includes it while the request is `pending`, meaning that it awaits admin action. It might be `null` even then, if it could not be computed. Once a request is `approved` or `denied`, `spend_summary` is `null`.